**How do I check whether Zoom Events emails were sent? What scope does that call need?**

Use `zoom_events:read:list_emails_status`, which the granular OAuth scopes reference in the Zoom plugin for Claude (anthropics/knowledge-work-plugins) lists for the "List event emails sent status" endpoint. The Zoom Events Emails group has one other endpoint, "List event email types", which uses `zoom_events:read:list_email_types`. Each has an `:admin` variant: `zoom_events:read:list_emails_status:admin` and `zoom_events:read:list_email_types:admin`. Watch the spelling when copying them, because the status scope uses the plural `emails` while the types scope uses the singular `email`.